# One-page briefing for an engineering lead: adopting strict tool use

**What it is.** Strict tool use is a setting on a Claude tool definition, `strict: true`, that makes the arguments Claude generates follow the tool's JSON Schema. The guarantee covers responses whose stop reason is `tool_use`.

**Which projects benefit.** Four needs point toward a strict definition instead of a non-strict one:

1. The team is building an agentic workflow, where reliability requires guaranteed schema conformance.
2. Tool parameters have to be validated.
3. Function calls have to be type-safe.
4. A tool is complex and its input has nested properties.

An order-management agent whose tool takes a nested address object matches at least the first and fourth items.

**Maturity and reach.** The feature is stable. Teams can use it directly on the Claude API or through a cloud provider. On AWS that means Amazon Bedrock, its bedrock-runtime variant, or Claude Platform on AWS. On Google Cloud it means Claude Models on Google Cloud, whether Anthropic managed or Google managed. Microsoft Foundry is covered as well.

**What is retained.** Prompts are not stored, and neither are Claude's outputs. The one cached item is the JSON schema, held for up to 24 hours counted from its last use. For zero data retention (ZDR), the feature's eligibility is listed as "qualified", and restrictions apply to the models designated as Covered Models.

**Suggested first move.** Inventory the agent's tools, mark those that meet any of the four needs above, and confirm that the deployed model is on the feature's supported list; `claude-opus-5-6` is one such model.